Product descriptions for an online furniture store began ending mid-sentence after the team moved its generator from Claude Haiku 4.5 to Claude Haiku 5.5. The spreadsheet that forecasts monthly spend also stopped matching reality.

Both symptoms can follow from the tokenizer, which splits text into countable tokens. On Claude Haiku 5.5, the same text yields approximately 30 percent more tokens than on Claude Haiku 4.5. The `usage` fields and token counting results therefore run higher, any given number of tokens holds less text, and a `max_tokens` limit tuned for the older model might cut off output of equivalent length.

The team should discard the counts measured on Claude Haiku 4.5 and count its prompts again with `model` set to `claude-haiku-5-5`. It should then revisit `max_tokens` and rebuild the forecast from Claude Haiku 5.5's counts and prices, including the higher prices that Claude Haiku 5.5 charges for long prompts.